Environment-based versioning for Agent Skills assigns one rule to production and another to pre-production work. In production, each Skill is pinned, which means that Claude API requests set `version` to a specific version. In development and testing, teams use the latest versions so that changes get validated before they are promoted to production. A request that omits `version` uses the latest version, which suits testing but exposes production agents to every new upload in the workspace.